**Q: I've been writing briefs for years and I'm picky. If I ask Claude's Litigation Legal plugin to write part of one, what standard is it aiming for?**

The component for that job is `brief-section-drafter`. According to the Litigation Legal listing in the Claude marketplace, it drafts a brief section in house style and keeps it consistent with the case theory. The listing spells out the standard in three parts: "every fact cited, every case checked, every argument tied to the theory." The unit of work is a section of the brief. It is meant to be used when the user says something like "draft the [section]", with the name of the wanted section filling the brackets.